Typing `ant` on a fresh Linux workstation gives a weather-alert developer nothing but a message that the command doesn't exist. Her teammate on a Mac hit the same wall and would rather install tools through his package manager.

The `ant` program is the command-line interface (CLI) for Claude Platform, and it has to be installed before it can sign anyone in or run CLI examples. One curl command works on macOS, Linux and Windows Subsystem for Linux (WSL):

```bash
curl -fsSL https://platform.claude.com/install/ant.sh | sh
```

That covers the Linux workstation. Her teammate can use the same line, or he can install through Homebrew, which is the option offered for macOS:

```bash
brew install anthropics/tap/ant
```

With the CLI installed, each of them runs `ant auth login` to sign in through the browser.